**Q: I always thought a new plugin version sits idle until an admin promotes it. Is that how it works for Claude Enterprise plugins?**

Not for an unpinned Plugin. Check `served_version_pinned` on the Plugin object in the Plugins API. While that boolean is false, a new version normally becomes the served version, the one claude.ai serves to members, when it is stored. "Normally" matters here: a version saved in claude.ai can wait for its content scan first, and during that time `served_version_id` differs from `latest_version_id`.

The field turns true once the served version has been pinned. Pinning can be done in two places: through Update Plugin in the Plugins API, or in claude.ai.